**Chart mismatch error during MCP tunnel setup, and upgrading isn't on this sprint's plan. Minimum change to remain on chart 2?**

When setup for a Claude Enterprise MCP tunnel reports `this release runs chart 2.x, and this is chart 3.x`, two things keep the install on Helm chart 2:

1. Use the chart address with `mcp-tunnel`. This holds whatever name your install has, so a custom install name doesn't change the address.
2. Leave `tunnel.connectTokenSecret` out of your values.

After those corrections, run setup again. The address with `tunnel` is chart 3. When you decide to move there, follow the "Upgrading from research preview" procedure and use a new `values.yaml`.